Including `web_fetch_20260209` or `web_search_20260209`, or a later version of either tool, in a Claude API request removes the additional charge for running code in that request. Input and output tokens are still billed at standard prices. One of the two web tools is enough to meet the condition. The tool whose calls become free under this rule is the code execution tool.